The clinical-trial-protocol-skill in the anthropics/life-sciences repository splits its work into subskills, which are markdown files of instructions, one for each step. It loads them on demand. The skill tells Claude to read a step's subskill file when that step is ready to execute, not before, and then to execute all the instructions within it. Its wording on the point is: "Do NOT read subskill files in advance. Only read them at the moment of execution."